**Q: Going from cloud to self-hosted in Claude Managed Agents: do our app's Google Cloud credentials, skills and MCP servers all need redoing?**

None of them do. When you move a Claude Managed Agents (beta) workload from a cloud environment to a self-hosted sandbox, the credentials your application uses stay valid, whether that's an API key, AWS credentials, or Google Cloud credentials. Your skills and MCP servers carry over too.

Don't confuse the application's credentials with the worker's. The worker is the new program you run to execute tool calls, and it normally authenticates with an environment key generated in the Claude Console. On Claude Models on Google Cloud (Anthropic managed) and Claude Platform on AWS, it uses the platform's credentials instead. Memory stores don't carry over on those two platforms.